**Q: We request offline access with our Claude login. I'd been treating that link as something only our side can shut off. Am I wrong?**

Yes, the user has that power too. The link you're describing is called a sign-in connection. In signing in with Claude (currently in beta), it's created whenever a sign-in includes offline access, the option an app asks for so that it can obtain new ID tokens after the first login.

Either party can end a sign-in connection: you as the developer, or the person who signed in. Your code therefore can't assume that a connection lasts until you close it. Requesting a new ID token is a way to check that the user's access hasn't ended.